**Troubleshooting Get Slack Workspace (Claude Tag, Claude API beta)**

This entry covers failures of `GET /v1/organizations/claude_tag/slack_workspaces/{id}`, the beta endpoint that returns one Slack workspace connected to Claude Tag.

**The response is HTTP 403.** The status alone does not identify the cause, because four specific errors share it. Read `error.details.error_code` in the response body, which tells them apart:

- `api_key_scope_missing`
- `claude_tag_writes_not_enabled`
- `compliance_configuration_restricted`
- `organization_level_scoped_api_key_required`

Log this code next to the status so that the failure can be identified later.

**The response is HTTP 503 and the URL contains `include_inherited=true`.** That query parameter asks for the settings that apply in the workspace after the organization's Slack defaults are taken into account. When one of the settings levels could not be read, the endpoint fails with 503 rather than resolve against it.

**The error is something else.** Like any method of the Claude API, this one can also return the general HTTP errors. Two parts of the request are quick to compare with a known form:

- The `id` path parameter is the workspace's identifier, a string beginning with `slws_`. A value without that prefix is not the right identifier.
- The endpoint accepts the optional headers `anthropic-version` and `anthropic-beta`. The example request sends `anthropic-version: 2026-10-21` and `anthropic-beta: experimental-claude-tag-2026-10-21`.

**The call succeeds but some settings are null.** This is not a failure when `include_inherited` is `false` or left out. A null setting is one that the workspace does not set and inherits.